**Common misconceptions about the MCP Apps Working Group**

MCP Apps is the official extension for interactive user interfaces over the Model Context Protocol (MCP). Several beliefs about its Working Group (WG) need correcting.

**"It is staffed by one company."** The Leads are Ido Salomon (MCP-UI), Liad Yosef (MCP-UI / Ora), and Olivier Chafik (Anthropic). The WG Members come from three organizations: Dominic Farolino from Google, Max Stoiber from OpenAI, and Anton Pidkuiko from Anthropic.

**"It ignores other UI protocols."** Content types and rendering targets are part of its scope. This includes support for methodologies like generative UI and interoperability with external protocols such as A2UI and AG-UI.

**"Conformance applies only to apps."** The WG defines conformance requirements for both apps and hosts, the products in which apps run. It also covers compatibility tests and app validation.

**"It writes only a specification."** Documentation is in scope too: API references, authoring guidance, host integration guidance, starter resources, and examples.

**"It handles discovery and every language SDK by itself."** These are cross-cutting topics shared with related groups. The Registry WG is the partner on how apps are discovered, distributed, and described with metadata. The SDK WG is the partner on per-language SDK support and consistency outside the TypeScript reference implementation.

**"It has no connection to agents."** The WG works with the Agents IG on interactive UI within agentic flows and task lifecycles.